**Q: What happens if my gateway rejects the per-turn control or thinking beta values from Claude Desktop?**

In Claude Desktop on 3P (third-party deployments), sessions on newer models such as Claude Sonnet 5.5 may send `per-turn-control-2026-07-01`, `thinking-token-count-2026-05-13` or `thinking-display-updates-2026-08-18` in the `anthropic-beta` header. The result depends on how the gateway or provider refuses one:

* **HTTP 400 or 422**: the session resends the request without that value.
* **HTTP 403 whose error message names the value**: Claude Desktop 19.39161.0 or later resends without it too.
* **Any other refusal**: each message on those models fails until you set `toolSearchEnabled` to `false` and users quit and reopen Claude Desktop.